**What does `{"restart": true}` from Claude's bash tool mean?**

*Saw it in my logs as the whole `tool_use.input`. Python handler.*

Claude is asking for a reset of the shell session. With the Claude API bash tool (`bash_20250124`), `tool_use.input` takes one of two forms: `{"command": "<string>"}` or `{"restart": true}`. Test for `restart` first. When it is present, reset the session that your application maintains and return a confirmation string. Only otherwise do you read `command` and run it.

```python
def handle_bash(tool_input, shell):
    if tool_input.get("restart"):
        shell.reset()
        return "Shell session restarted."
    return shell.run(tool_input["command"])
```

Here `shell` stands for your own session object. Its `run` method has to treat the command as untrusted model output and return combined stdout and stderr.